**Manual removal of thinking blocks, step by step**

Manual removal clears the Claude API error "The block is bound to a different conversation" on models with preserved thinking, such as `claude-mythos-5-1`.

1. Delete the block the error names, plus each `thinking` and `redacted_thinking` block that follows it. Stopping short makes the error name the next invalid block.
2. If the history includes `role: "system"` messages or two consecutive messages with the same role, delete every `thinking` and `redacted_thinking` block instead.
3. Keep all other blocks and resend.
4. Never restore what you removed.